**My week-ahead briefing in Claude Cowork turns up a pile of things to do before each meeting, some mine and some other people's. Is there a skill for keeping track of them, or is /start all I get?**

There is a second skill for that. The Productivity plugin for Claude Cowork includes `/task-management`, which tracks the prep tasks that fall out of the week-ahead briefing along with who owns each one. The two skills divide the job: `/start` walks next week's calendar and writes a context-and-agenda brief per meeting, and `/task-management` handles the follow-on prep work and its owners. Both come with the Productivity plugin, which may not be available to you yet if your admin manages plugins.